**`builtinBrowserEnabled`**

`builtinBrowserEnabled` is the managed configuration key that turns on the built-in browser in Claude Desktop on third-party (3P). The browser is off by default. An admin sets the key to `true`, and the browser turns on after Claude Desktop restarts, adding a **Browser** pane to tasks and Code sessions. In the in-app configuration window, the same setting appears under **Built-in browser** in the **Capabilities** section. Organizations that manage the app from the Enterprise Admin Console don't follow these steps, because they turn the browser on from the console instead.